Ten unscored warm-up searches come ahead of the real measurement when the Claude Cookbook's contextual retrieval guide for RAG (September 13, 2024) tests hybrid semantic and BM25 search. Those ten are the opening queries of the evaluation set, and their output is assigned to `_` and ignored. Scoring of Pass@k (whether golden, meaning correct, chunks rank within the first k results) starts afterward, at k of 5, 10 and 20 unless the caller passes other values. The Python function that does this is `evaluate_db_advanced`, and it calls `retrieve_advanced` for each search.

```python
if k_values is None:
    k_values = [5, 10, 20]
# ...
for query_item in original_data[:10]:
    _ = retrieve_advanced(query_item["query"], db, es_bm25, k_values[0])
```